**Any rules for what a Claude tag value can contain? Some of our codes are long and have commas.**

Long codes with commas are fine. On Claude Enterprise, a tag value, the code itself such as `CC-1042`, can be up to 256 characters and may include spaces and commas. What gets rejected are values that rely on invisible characters, for example combined emoji or some Persian or Sinhala words. There is also a visibility point to consider when you choose wording: every user in your organization can see tag names and values, so keep sensitive information out of both.